**Comparison: What Inductive Bio Offers Through Claude and What Its Full Suite Covers**

Inductive Bio's models address ADMET, an abbreviation for absorption, distribution, metabolism, excretion, and toxicity. Their job is to predict the chemical and pharmacokinetic properties that decide whether a molecule can become a viable drug. The company's Claude marketplace listing separates the models reachable through its MCP (Model Context Protocol) server from the full suite.

| | MCP server for Claude | Full suite |
|---|---|---|
| Coverage | Two physicochemical properties | All tiers of ADMET assays, according to Inductive Bio |
| Named properties or assays | LogD (lipophilicity), pKa (acid/base ionization) | Microsomal stability, efflux, CYP inhibition, brain penetration, hERG inhibition, and more |
| Route to access | Through the MCP server | Reach out to Inductive Bio at https://www.inductive.bio/book-a-demo |

The main difference is breadth. Users of the MCP server work with the LogD and pKa models. The full suite extends across the tiers of ADMET testing, and the five assays that Inductive Bio names are examples from a longer list.

Access differs as well. The LogD and pKa models are available to users through the server, while the full suite calls for contacting the company by way of its demo booking page.

One further claim accompanies the description of the full suite. Inductive Bio says its models "are fine-tuned to each customer's chemical space to advance predictive performance."